# Refactoring recipe: separating fixed and changing text for Claude prompt caching in Python

A contract assistant sends Claude Opus 5.6 the same instructions and reference text on every call, along with a fresh timestamp and question. Two changes make that request cacheable in the Messages API.

**Change 1: move static content to the front.** Tool definitions, system instructions, context and examples go at the start of the prompt. Anything produced per call goes after them.

**Change 2: mark where the reusable part ends.** Set `cache_control` on that block, which makes it the cache breakpoint.

```python
import anthropic

client = anthropic.Anthropic()

def ask(instructions, reference_text, timestamp, question):
    return client.messages.create(
        model="claude-opus-5-6",
        max_tokens=1024,
        system=[
            {"type": "text", "text": instructions},
            {
                "type": "text",
                "text": reference_text,
                "cache_control": {"type": "ephemeral"},
            },
        ],
        messages=[{"role": "user", "content": f"{timestamp}\n{question}"}],
    )
```

The `instructions` block needs no marker of its own. One breakpoint at the end of the static content can be enough, because automatic prefix checking finds the longest prefix that a prior request already wrote to the cache. The prefix must still reach the minimum cacheable length, which is 512 tokens for Claude Opus 5.6 on the Claude API.

**The placement to avoid.** Picture a prompt with five static blocks and a sixth containing the timestamp and user message. With the marker on block 6, the prefix hash is different on every call. Blocks 1 to 5 have no entries to fall back on, since nothing was ever written there. Each call pays for a write and never receives a read. Shifting the marker to block 5 fixes it, and the function above applies the same fix by marking `reference_text`.